**Porting key-based code to Claude Models on Google Cloud (Anthropic managed)**

An integration being moved to Claude Models on Google Cloud (Anthropic managed) has to authenticate with Google Cloud credentials, whether it sends model requests or makes administrative calls. Any part of it that presents a key needs to change. The unsupported mechanism is the API key, and the exclusion extends to Admin API keys.